**Q: Nobody on my team remembers our workspace retention setting, and I must record it before a self-hosted Claude Managed Agents restore. What do I write down?**

If you can't find it, note `0`, unless you're certain that nobody ever set a value.

Search in the right place first. The setting is `CMA_SANDBOX_WORKSPACE_KEEP` in `.env` or `dispatcher.retentionDays` in the sandbox values files. During a rollback, the old release's files may omit it or carry an older value, so read the newer release's `.env`, or run this for each sandbox chart release:

```
helm get values <release> --namespace <namespace>
```

A `0` set temporarily, for a pause, rollback, or restore, isn't your usual value. Note the value that came before it.